Amara's collector turns away any request that arrives without a token. She wants the Claude API to deliver traces to it, and her first idea is to embed the credentials in the URL, which isn't allowed for `endpoint_url`.

The place for them is the `headers` map of a telemetry destination, the OpenTelemetry endpoint registered with `POST /v1/organizations/telemetry_destinations`. The Claude API sends these request headers with every delivery, and they typically hold the collector's authentication header, such as `authorization`.

```json
{
  "endpoint_url": "https://gateway.example.com",
  "workspaces": {"type": "all"},
  "headers": {"authorization": "<collector token>"}
}
```

When Amara reads the destination later, she won't get the token back. The API never returns header values, and reads show only `header_names`. She can confirm that `authorization` is registered, but she needs her own copy of the value.